One tracing switch covers the whole `ant` CLI, so there is no separate option to learn for messages, files, agents or sessions. Whatever Claude API endpoint a command calls, the same global flag prints its full HTTP request and response to stderr, hiding API keys. A global flag is one that applies across endpoints instead of belonging to a single subcommand, and the one for tracing is `--debug`.

```bash
ant --debug beta:agents retrieve --agent-id agent_01...
```